**Why the new cap came out as five dollars**

Hana works in finance operations at a design agency that is billed in US dollars. She meant to give an illustrator $500 of Claude spending room and typed 500 into her approval script. The illustrator was blocked again almost immediately.

The cause is the unit. In the Claude API's beta Approve Spend Limit Increase Request endpoint (`POST /v1/organizations/spend_limit_increase_requests/{spend_limit_increase_request_id}/approve`), the `amount` body parameter is the new per-user spend limit, expressed in minor units of the currency. For USD the minor unit is the cent, so "500" is $5.00 and "50000" is $500.00. The value is a non-negative integer written as a decimal string, in quotes and without a decimal point. Hana's corrected body for a $500.00 limit is:

```json
{
  "amount": "50000"
}
```